The account credit that a workspace receives on switching to Claude Team plan for scientists pricing comes from the unused portion of a prepaid annual Claude Team term. It arises when the discount is applied partway through that term, which also moves the plan to monthly billing. The credit is applied automatically to the workspace's future monthly invoices, and this continues until it is used up. It is not refunded to the original payment method.